**Q: I'd like one Claude Code subagent to have an extra MCP server and some hooks of its own. Where does that go?**

Both go in the subagent's frontmatter. The `mcpServers` field adds MCP (Model Context Protocol) servers on top of any the subagent inherits. An entry is either the name of a server you have already configured, like `"slack"`, or an inline definition whose key is the server name and whose value is a full MCP server config. The `hooks` field holds lifecycle hooks scoped to that subagent.

Plugin subagents are the exception: Claude Code ignores both fields for them. Copy the agent file into `.claude/agents/` or `~/.claude/agents/` if you need them. Plugin authors can ship `hooks/hooks.json` and `.mcp.json` instead, which apply whenever the plugin is enabled.